An internal admin screen is on the backlog of a beekeeping-supply shop. Its only purpose would be to let the developer look over what the shop's Claude agent depends on and retire old items a few times a year. He estimates a week of work.

The Anthropic CLI, `ant`, already covers this occasional upkeep. Its control plane, meaning the resources that are set up and maintained rather than created per task, includes skills, vaults and files alongside agents and environments. These are touched once per deploy or ad hoc, from CI or a terminal. Typical calls are `list` to see what exists, `retrieve` to look at one resource and `archive` to retire one, with the `--debug` flag available for troubleshooting.

Sessions and events are different. They change on every task or turn, so they stay in the shop's application code through the SDK.